A roofing contractor notices that one of her installers clocked in on Tuesday morning and never clocked out. She figures he probably worked his usual shift and wonders whether the assistant could just fill it in. The payroll-prep skill, part of Anthropic's small-business plugin in the anthropics/knowledge-work-plugins repository, tells Claude not to. It must never guess a punch (a clock-in or clock-out time), a pay rate or a worker's classification. Unknown hours are reported as unknown, with the person's name and the date, so the contractor hears which installer and which day. The skill also rules out correcting an anomaly silently, even one that looks obvious, because the owner may know something Claude does not. Claude raises the flag, the contractor decides what the real answer is, and Claude records her answer and applies it.